Pilots built on Claude for commerce, Anthropic's open-source blueprint for shopping and merchant agents, can get by with a partial backend. The shopping agent reaches your systems through one backend interface that spans catalog, cart, preferences, order, policy, and fulfillment services. For a pilot, implementing search and product details is sufficient, and the remainder of the interface can be stubbed, that is, filled with placeholders in place of real integrations.